Putting a Claude ticket classification prompt into service starts with a function signature around the API call: a ticket string goes in, and a one-sentence summary plus an intent label come out. Where a traditional ML automation already exists, its signature is the one to match. Otherwise, Anthropic's ticket routing example offers a model, called like this in Python:

```python
summary, intent = classify_support_request(ticket_contents)
```

C# spells it `ClassifySupportRequest()`, while TypeScript, Go, Java and PHP use `classifySupportRequest()`.